**A connection that works in Excel, PowerPoint, and Word but fails in email**

An organization's LLM gateway, Amazon Bedrock, Vertex AI, or Microsoft Foundry connection can serve the Claude add-ins for Excel, PowerPoint, and Word while one Office app still fails. That app accepts only two ranges of models: Claude Opus 4.7 or later, and Claude Sonnet 5 or later. Being recent isn't enough, since a newer model outside the Opus and Sonnet families doesn't count. The add-in with this narrower model support is Claude for Outlook.